**Thinking parameters and Claude prompt caching**

Thinking parameters affect the prompt cache on the Claude API because the thinking configuration is rendered into the prompt. Switching thinking modes, or changing the budget in extended mode, invalidates cached message prefixes. The same change can invalidate cached system prompts and tools as well. Altering the `output_config.effort` value between requests can have the same effect on prompt caching.